**Finding and running tools on an MCP server**

Working with the tools on a Model Context Protocol (MCP) server involves two needs: learning which tools exist, and running one of them. To find out what is available, a request uses the method that answers with an array of tool definitions and schemas, which is `tools/list`. To run a particular tool and get back the result of its execution, the request names the other method:

```json
"method": "tools/call"
```